**I assumed the Claude Code status line only refreshes after Claude replies. Is that the only thing that re-runs my script?**

No, a new assistant message is just one trigger among several. After the initial run at session start, Claude Code re-runs the status line script (the command that produces the bar at the bottom of the interface) on triggers such as these:

* A new assistant message arrives.
* `/compact` finishes.
* The permission mode changes.
* Vim mode toggles.
* You change the `command` in your `statusLine` settings.
* A `refreshInterval` timer elapses, if you have set one.

`refreshInterval` is an optional `statusLine` field that re-runs the command every N seconds, with a minimum of `1`. Leave it unset and the script runs only on events.